**Optional fields on `bash_20241022` and `bash_20250124`**

The `bash_20241022` and `bash_20250124` tool definitions in the beta Claude Messages API take the same five optional fields beyond `type` and `name`. `allowed_callers` is an array of caller values, `cache_control` is a `BetaCacheControlEphemeral` object or null, `defer_loading` is a boolean, `input_examples` is an array of maps, and `strict` is a boolean. Any of the five can be omitted.

```json
{
  "type": "bash_20250124",
  "name": "bash",
  "allowed_callers": ["direct"],
  "defer_loading": false,
  "strict": true
}
```